Reaching a business that speaks a different language, calling somewhere in a different timezone, and lining up several calls together are three calling needs that one Claude plugin says it covers. The claim comes from that plugin's own page in the Claude marketplace, which presents all three as things a user can request through Claude. The plugin making the claim is Popcorn, which connects a user's phone number to Claude.